**Matching rules for `allowed_hosts` on an Anthropic vault credential**

`allowed_hosts` lists the destination hosts of the outbound requests that an Anthropic vault credential's secret is substituted into. In the `anthropic_beta_vault_credential` data source of the Anthropic Terraform provider (public beta), its full path is shown below. An entry matches the request host exactly. A wildcard entry such as `*.example.com` matches any subdomain of `example.com`, but it does not match `example.com` itself.

```
auth.environment_variable.networking.limited.allowed_hosts
```